# Design note: a per-issuer report of federation rules

**Goal.** Produce a table that shows, for a chosen federation issuer, each federation rule's match settings and the service account that it targets.

**Data source.** The report reads from the Claude API's List Federation Rules endpoint, `GET /v1/organizations/federation_rules`. The job authenticates with an OAuth access token scoped to `org:admin`, since the endpoint does not take Admin API keys.

**Filtering.** The job passes the optional `issuer_id` query parameter, a string, so that the API returns only the rules that reference the chosen issuer. This avoids downloading all rules and filtering locally. For an organization-wide report, the job omits the parameter.

**Match columns.** The column list follows a sample response, in which each rule's `match` object has four keys:

| Key in `match` | Handling in the report |
|---|---|
| `audience` | One column |
| `subject_prefix` | One column |
| `condition` | One column |
| `claims` | A map of string values, flattened into `key=value` pairs |

**Target columns.** The sample's `target` object has `"type": "service_account"`, a `service_account_id` that begins with `svac_` (such as `svac_01SDCCSbTxrXDpWc1phhtcfK`), and a `service_account_name`. The report prints the name for readers and keeps the ID beside it.

**Extraction.** Applied to each page of results, this `jq` program yields one row per rule:

```bash
jq -r '.data[] | [
  .id,
  .match.audience,
  .match.subject_prefix,
  .match.condition,
  (.match.claims // {} | to_entries | map("\(.key)=\(.value)") | join(";")),
  .target.service_account_id,
  .target.service_account_name
] | @tsv'
```